An operations engineer runs a news-summarizing service in several deployments. He wants to adjust how Claude requests are traced per deployment without editing code, and needs to know which settings allow that.

The Anthropic SDK's OpenTelemetry options control what goes into spans, the trace records the SDK emits, and where they are sent. Each can be set in code, and four also have an environment variable:

- `ANTHROPIC_OPEN_TELEMETRY_TRACES_CONTENT_MODE=content` includes prompts and responses.
- `ANTHROPIC_OPEN_TELEMETRY_TRACES_MAX_CONTENT_BYTES` changes each span's content limit.
- `ANTHROPIC_OPEN_TELEMETRY_PROPAGATION=false` stops trace context and baggage headers (an option in every SDK except C#).
- `ANTHROPIC_OPEN_TELEMETRY=false` turns spans off.

Two options are code-only: `conversation_id`, which links calls into one conversation, and `tracer_provider`, which picks the provider that receives spans (Python SDK names). Passing `open_telemetry` to the client overrides all four variables.